The developer of a vinyl record pricing app has converted an MCP (Model Context Protocol) server's tools in Go and now hunts for a special constructor that accepts them. None is needed. The results of `mcp.NewBetaTool` are gathered in an ordinary `[]anthropic.BetaTool`, and the Anthropic Go SDK's beta tool runner, which handles Claude's tool use loop, takes that slice the same way it takes tools written by hand.

```go
params := anthropic.BetaMessageNewParams{
    Model:     "claude-opus-5-6",
    MaxTokens: 16000,
    Messages: []anthropic.BetaMessageParam{
        anthropic.NewBetaUserMessage(anthropic.NewBetaTextBlock("Price this first pressing.")),
    },
}
runner := client.Beta.Messages.NewToolRunner(tools, anthropic.BetaToolRunnerParams{BetaMessageNewParams: params, MaxIterations: 5})
message, err := runner.RunToCompletion(context.Background())
```

`tools` is the converted slice, `params` carries the request, and `MaxIterations` is set to 5. The MCP session behind those tools has to be left open until the runner finishes.